**Q: Chargebee plugin for Claude: how many tools, and how are they organized?**

The Chargebee listing in the Claude marketplace shows 24 tools. Two are agent tools, `docs_explanation_agent_as_tool` and `code_generation_agent_as_tool`. The other 22 are lookup tools, each named with one of six prefixes:

- `customer_lookup`: 4 tools
- `data_lookup`: 2 tools
- `products_lookup`: 8 tools
- `subscription_lookup`: 3 tools
- `payment_intent_lookup`: 1 tool
- `invoice_lookup`: 4 tools

A lookup tool's full name is the prefix, a hyphen and then the specific tool, as in `invoice_lookup-retrieve_invoice_tool`. The two agent tools carry none of these prefixes.